**List Environments with curl**

List Environments, the Claude API's beta `GET /v1/environments` method, is called with curl against `https://api.anthropic.com`. The documented command sends three headers: the API version `2026-10-21`, the Managed Agents beta `managed-agents-2026-04-01`, and an `Authorization` header that carries the API key as a bearer token, read from the shell variable `ANTHROPIC_API_KEY`.

```bash
curl https://api.anthropic.com/v1/environments \
    -H 'anthropic-version: 2026-10-21' \
    -H 'anthropic-beta: managed-agents-2026-04-01' \
    -H "Authorization: Bearer $ANTHROPIC_API_KEY"
```